**Q: Can I move Claude Code's personal config out of `~/.claude`?**

Yes. Set the `CLAUDE_CONFIG_DIR` environment variable to the directory you want, and Claude Code keeps your personal settings, session history, and plugins there instead of in `~/.claude`. For example, in a POSIX shell:

```bash
export CLAUDE_CONFIG_DIR="$HOME/claude-config"
```

The folder name in this example is arbitrary. What the variable replaces is the home-directory location, which is normally `~/.claude` (or `%USERPROFILE%\.claude` on Windows) and applies to all your projects on the machine.